**Two years out, what does Anthropic's scientific-problem-selection skill expect?**

Four things. At the 2-year horizon, the skill expects published results or strong progress, dead-end projects avoided, a career aligned with the scientist's goals, and time well-spent. The first item is worded as an alternative, so strong progress counts even without a publication. Two years is the longest of the horizons the skill describes, following the immediate and 6-month ones. The skill belongs to the bio-research plugin in Anthropic's knowledge-work-plugins GitHub repository and guides scientists through picking a research problem, assessing its risks and planning the project.